**A reviewer that already knows the checklist**

Helen, a staff engineer, wants code reviews done away from her main Claude Code conversation, but by a worker that already knows her team's review checklist. She assumed she had to choose between shared instructions and isolation.

Claude Code lets her have both, because skills (reusable instructions, knowledge or workflows) and subagents (isolated workers with their own context) combine in two directions. A custom subagent can carry its own instructions and preload specific skills through its `skills:` field. Going the other way, a skill can run in an isolated context by using this setting:

```
context: fork
```

Helen can define a custom review subagent that names her checklist skill in `skills:`. If she would rather start from the checklist itself, she can give that skill `context: fork` so it runs apart from her conversation.